**Most of my custom code is history plumbing. Which of those patterns will `prefix_diff.py --scan` pick up?**

For message history, the scan looks for:

- slicing of the messages array
- tool results trimmed after the fact
- reminder tags stripped with a regex
- thinking blocks filtered out
- round trips through your app's own message model
- media caps
- URL re-signing

Each pattern can change what was already sent to the Claude API. On a model with preserved thinking (Claude Haiku 5.5, for example), the API checks replayed `thinking` blocks against the conversation before them, so such a change loses the later reasoning or fails the request. The scan prints these as `file:line` leads found by regex. None is a finding until you have read it and confirmed it with the pair diff of consecutive requests or the API's response.